**Why MCP tools stay deferred after their total drops**

Suppose you resume a Claude Code session, your MCP servers are reconnecting, and the tool definitions now add up to less than your threshold, yet the tools are still not loaded upfront. That can happen in the threshold mode set by `ENABLE_TOOL_SEARCH=auto`. Tool search, which defers MCP tools until they are needed, had turned on earlier in the same conversation and remained on after the total shrank. You can leave it alone, since Claude pulls in each tool as a task calls for it. In `/context`, such tools carry the label `(deferred)` or `(loaded on-demand)`.